Priya, in-house counsel at a furniture importer, usually sends polite letters to late-paying retailers, but this retailer has ignored her for months. She wonders whether her drafting tool will simply reuse her usual style. The `demand-draft` skill, part of the litigation-legal plugin in Anthropic's claude-for-legal repository, is written to avoid that. Before its pre-draft gate, the checklist that runs ahead of any drafting, it tells Claude to confirm the posture for this particular matter: tone, response window, marking and signer. Claude reads the `## Posture` section of the completed intake if there is one and asks Priya if there isn't. The skill's reason is that "Demand-letter tone and terms are case-by-case, not a practice default." A posture that the intake missed gets captured at this step, and Claude is told not to fall back to a practice-level default.